Orion by Gravity is a plugin in the Claude marketplace, listed at claude.com/marketplace/plugins/orion. The listing page has an "Add to Claude" link for adding the plugin to Claude. Its tagline reads "Get insights from your autonomous AI analyst," which presents Orion as an AI analyst that a Claude user can draw on for insights.